Model reasoning, along with prompts and responses, is stored under Enterprise Frontier Safeguards (EFS, in beta) in an encrypted format that belongs to Anthropic. Nobody on your team can read that data, even when it sits in your own bucket. Its name is Sealed Safety Data. For people who need to see what was asked and answered, EFS has a second form: a readable copy of a prompt and response, called a Transcript.